A corporate treasurer has his forecast open in Excel and is working with Claude inside the spreadsheet itself. He wonders how next year's growth line will be entered, and whether he must run something afterward to refresh the numbers.

The 3-statement-model skill in Anthropic's anthropics/financial-services repository covers this setting, where Claude runs as an Office Add-in through Office JS. It tells Claude to use Office JS directly and to put formulas into cells like this:

```js
range.formulas = [["=D14*(1+Assumptions!$B$5)"]]
```

For derived cells, `range.values` is never to be used. To move between tabs, Claude calls `context.workbook.worksheets.getItem(...)`.

As for the treasurer's second question, there is no separate recalculation step in this environment. Excel computes the formulas natively, so his growth line draws on the driver in `Assumptions!$B$5` without any extra script.